**Q: I'm new to Rootly and haven't learned its API. Am I right that the Rootly plugin for Claude lets me just type a question in plain language and get data back?**

That's right. The Rootly plugin includes `ask`, which accepts natural language questions, translates each one into Rootly API calls and returns structured answers. You phrase the question in ordinary words, and `ask` does the translation into API calls. The subjects it takes questions about are incidents, on-call, services and reliability data, so a question about an incident or about on-call falls within what it handles.